**Why Claude Code may read a skill's frontmatter as plain content**

Sometimes Claude Code handles a whole `SKILL.md` as skill content: the YAML settings and the dashed markers around them end up as part of the text instead of configuring the skill. This happens when something, such as a heading, sits above the frontmatter. The fix is to move the block to the very top so that line one of the file is the opening `---`.

```yaml
---
description: Deploy the application to production
---

Deploy the application:
```